Finding a legal skill that matches a given task, and seeing what its instructions say, can both be done from inside Claude. The user searches a catalog in which each skill covers a specific legal workflow, then previews the practitioner-authored instructions of the one that fits. This search and preview is what the Claude marketplace listing describes for the Lawve AI plugin.